**Authenticating to a remote MCP server from Claude Code**

A remote MCP server that requires OAuth could be used from Claude Code starting on June 18, 2025. That date's release covered both remote kinds, SSE and HTTP, and also brought two related additions: Streamable HTTP servers and @-mentions for MCP resources. Its version number was 1.0.27. One week later, on June 25, 2025, Claude Code gained support for discovering an MCP server's OAuth Authorization Server, which shipped as version 1.0.35.